**`transaction_info.transaction_status` in PayPal reconciliation**

`transaction_info.transaction_status` is the PayPal report field that decides which transactions the month-end-prep skill of Anthropic's Small Business plugin works with. The skill's settlements reference says to use only the values `S` (Success) and `P` (Pending). It treats status `F` (Funds on Hold) differently: those transactions have not been deposited yet, so they should be noted separately, and they will appear in next month's settlement.